**We host our own Claude Managed Agents server. None of our custom tools sets a policy, since the default suits us. Is leaving it out harmless?**

Not on that setup. On a self-hosted Claude Managed Agents server, and on Amazon Bedrock too, at least one custom tool of the agent needs `permission_policy` set. If none has it, the agent's `agent.custom_tool_use` events arrive with no `evaluated_permission`, the field that your client checks before it runs a call. One tool with the field is enough:

```json
{
  "type": "custom",
  "name": "get_weather",
  "description": "Fetch current weather for a city.",
  "input_schema": {
    "type": "object",
    "properties": { "city": { "type": "string" } },
    "required": ["city"]
  },
  "permission_policy": { "type": "auto" }
}
```

The three policies are `always_allow` (the default), `always_ask` and `auto`.